**`session.thread_created` event (Claude Managed Agents, beta)**

`session.thread_created` is emitted in the Claude API's Managed Agents beta when a child thread is created. It is written to the parent thread's output stream, so clients observing the session see the creation. Besides `id` and `processed_at`, it carries:

- `agent_name`: the name of the callable agent the thread runs.
- `session_thread_id`: the public `sthr_` ID of the new thread.
- `workflow_run_id`: the workflow run that created the thread, or `null` for any other thread.